The variance-commentary skill, part of Anthropic's anthropics/financial-services repository, covers the case where the data does not reveal why a line moved. The driver is the one-sentence explanation of a variance from underlying activity, and when it isn't clear from the data, Claude is told to write "driver unclear — flag for controller". The skill directs Claude to use that wording rather than invent a driver.